Putting the entry `REPL` in `disabledBuiltinTools` blocks an experimental feature that reached third-party (3P) deployments with Claude Desktop v18.57950.1 on 2026-12-08. People on Bedrock, Vertex AI or Foundry could opt in through `settings.json`, for local Code sessions as well as Linux and Mac SSH hosts. In that release, installs set up by a device profile or a server were excluded, so the entry mattered for the other installs. The feature is Code Mode.